**How long does Claude Code trust its cached information about an MCP server before refreshing it?**

That window is set by the environment variable `MCP_DISCOVERY_CACHE_TTL_S`, in seconds, with a default of 900. It governs entries in Claude Code's MCP discovery cache, which covers remote HTTP or SSE servers you've used before. The cache is off by default unless a gradual rollout enabled it for your account, and `MCP_DISCOVERY_CACHE=1` turns it on.

An entry younger than the TTL is used with no refresh. If Claude Code starts and the entry is older than the TTL, it still uses the entry but refreshes it in the background. Past `MCP_DISCOVERY_CACHE_MAX_STALE_S` (4 hours by default), the entry is discarded. That second variable also caps the TTL, so a larger TTL value gets you no more than the stale limit.

```bash
export MCP_DISCOVERY_CACHE_TTL_S="1800"
claude
```